**Why Claude Code picks System32's `powershell.exe` on Windows**

A Windows user with neither Git Bash nor a `pwsh` on PATH may see Claude Code use the System32 copy of `powershell.exe`, even though another copy is listed earlier on PATH. The cause is a start-up speed improvement in which Claude Code looks straight away in the standard places where PowerShell is installed. It shipped on November 17, 2026, in Claude Code 2.1.327.